**Q: I'm new to this and mostly care about starting and tracking runs. Which Process Street tools in Claude deal with workflows and their runs?**

Seven of the tools in the Process Street integration for Claude deal with workflows and workflow runs. As named on the Claude marketplace listing, they are:

- `listWorkflows`
- `listWorkflowRuns`
- `getWorkflowRun`
- `createWorkflowRun`
- `deleteWorkflowRun`
- `assignWorkflowRun`
- `listWorkflowRunAssignees`

Going by the names, `listWorkflows` is about workflows themselves, while the other six are about runs: listing, getting, creating, deleting and assigning them, and listing their assignees. The Process Street listing's description also says that you can inspect run history and trigger new runs.